Getting a pasted chart or table to the right size on a slide starts before the paste, by finding out the dimensions of the area it should fill. The object is then pasted and resized straight away to fill that area. A readability check on all text follows, and the last step, taken only if needed, is adjusting internal elements like the axis labels or the position of the legend. This five-step sequence is the "Proper Sizing Workflow" in the formatting standards of the Pitch Agent plugin's pitch-deck skill, in Anthropic's anthropics/financial-services repository.